# Decision guide: which US entry in the AI Governance Currency Watch fits the question

The AI Governance Currency Watch is a list of fast-moving AI law kept in the AI Governance plugin (`ai-governance-legal`) of Anthropic's claude-for-legal repository. This guide matches common topics to some of its US entries. All statements reflect the file's status as of May 2026 and should be verified against a current source.

**If the question concerns chatbot disclosures,** see Nebraska LB 525, the Conversational AI Safety Act. Signed April 14, 2026, it covers disclosure to minors and disclosure that a chatbot is not human.

**If it concerns therapy delivered by AI,** see Maine LD 2082, signed April 13, 2026. The file says it prohibits such therapy without a licensed professional.

**If it concerns whether AI is a legal "person,"** see Tennessee SB 837, under which "person" in the Tennessee Code does not include AI.

**If it concerns enforcement in Texas,** see TRAIGA, in force January 1, 2026. Only the Texas Attorney General enforces it, with $10K–$200K per violation and a 60-day cure period.

**If it concerns an Illinois employer,** keep two laws apart. AIPA (820 ILCS 42) addresses video interview consent and has been in force since 2020. HB 3773, the Human Rights Act AI amendment in force January 1, 2026, requires notice and forbids using AI to discriminate in hiring, promotion, discipline or discharge.

**If it concerns sharing training data,** see the federal entry on the FTC's §5 theory, which the file calls expanding. It cites *FTC v. Humor Rainbow/OkCupid* (March 2026), where undisclosed training-data sharing was treated as a §5 violation.